An IT generalist at a small logistics company is sorting three planned features by how far each reaches: one shows an employee their own calls, one schedules calls for anyone on staff, and one displays how the company's Zoom account is configured.

The last part of a Zoom Granular scope, called the access level, marks exactly this. Granular scopes are Zoom's four-part OAuth permission strings, and the OAuth skill of the Zoom plugin in Anthropic's knowledge-work-plugins repository describes three access levels. `user` covers the user's own data, as in `meeting:read:meeting:user`. `admin` covers account-wide access, as in `meeting:write:meeting:admin`. `account` covers account settings, as in `account:read:settings:account`.

His three features line up with those examples in order: `user` for the personal view, `admin` for company-wide scheduling, and `account` for reading the settings.